Before letting his team add a development-process plugin, an engineering manager at a logistics firm wants to know who built it and whether anyone has confirmed that person's identity. The Claude plugin marketplace listing for Harness Loop answers both questions. The plugin is made by Thinh Le, and the developer tier shown is Verified. The marketplace explains the label this way: "Verified plugins come from developers whose identity Anthropic has verified." That wording concerns the developer's identity. The manager still reads what the plugin includes to judge whether it fits his team: five stage skills and five role agents covering UI design, technical design, write, review and verify, which the listing describes as a portable process for AI coding agents.